**Q: Is it safe to peek at what Claude sent back from inside a PHP middleware? Some of my calls use `createStream()`.**

It depends on the kind of response. For non-streaming calls, an Anthropic PHP SDK middleware may read the response body, but it must leave the SDK something to decode afterward. Either rewind the body after reading it, or return `$response->withBody(...)` with a new body.

Streaming calls, such as `$client->messages->createStream()`, are different. A streaming body can't be rewound, so your middleware must pass it through unread. Since middleware runs around every HTTP request the client sends, a middleware on a client that makes both kinds of call should read only the non-streaming bodies.